**We don't use cost codes. Where's the toggle to switch off project tags in Claude?**

Turning them off goes through your account team, so contact them if you want project tags disabled. You may not need to. On Claude Enterprise plans, project tags are on automatically for eligible organizations, with no setting to turn on, but they don't change anything until an Owner creates a tag, which is a reporting category such as `cost_code`. If nobody in your organization creates one, the feature has no effect on your users' projects, chats, or sessions.